**What should my first eval run write into `baseline/`?**

*I'm wiring up the starting-point run for `/claude-api hillclimb` on a Claude app, with two reps per case. One transcript per case is enough, I assume?*

Save one per rep, where a rep is a repeat run of the same case. In the default layout the folder contains:

```
baseline/
  results.jsonl
  summary.json
  traces/
    <id>_rep<k>.json
```

`results.jsonl` has one JSON object per case and rep, `summary.json` is the per-variant header, and each trace file is a full transcript. With two reps, every case gets two rows and two trace files. Write traces for all cases, train and test alike. The analyzer that proposes changes is handed only the train ones.